**Must I rebuild Claude's reply block by block to get it into a `[]anthropic.BetaMessageParam` slice? It feels like a lot of Go code for one turn.**

Skip the rebuilding. The response from `client.Beta.Messages.New` has a `.ToParam()` method, and its result can be appended straight to the message history you send on the next request:

```go
resp, err := client.Beta.Messages.New(ctx, params)
if err != nil {
    log.Fatal(err)
}
params.Messages = append(params.Messages, resp.ToParam())
```

`.ToParam()` is the round-trip method for beta conversations, including ones that use compaction or context editing. If you went looking for a `NewBetaAssistantMessage` function to build the assistant turn, you won't find one, because the Anthropic Go SDK doesn't provide it.